**sec-default's held-verdict notice**

sec-default, the Claude Code mod that acts as the security default for organizations, tells a person when it has held a verdict over one of their installed plugins on the `tool.check` event. The message goes to the transcript and the debug log, once for each name and kind in a session. For a deny rule it reads:

```
The deny rule in your settings (<rule>) stands over <plugin>'s answer on this <tool> call (allowModsToOverrideDenyRules)
```

The wording does not change between a plugin answer that was looser and one that kept the decision under other words or another rule.